**Comparison: the CA certificate and the server certificate of an MCP tunnel**

Two certificates are generated in the MCP tunnels quickstart on Claude Platform, and they are easy to confuse. MCP tunnels (research preview) let Claude call a private MCP server. The tunnel's proxy container terminates inner TLS with a server certificate, and a certificate authority (CA) that the developer controls signs it. Both are produced with OpenSSL 1.1.1 or later, which comes preinstalled on macOS and most Linux distributions but is a separate install on Windows, where `openssl` must be on the `PATH`.

| | CA certificate | Server certificate |
|---|---|---|
| Certificate file | `data/ca.crt` | `data/tls.crt` |
| Key file | `data/ca.key` | `data/tls.key` |
| Key type | RSA 2048 | RSA 2048 |
| Common name | `mcp-tunnel-ca` | `${TUNNEL_DOMAIN}` |
| Validity | 3650 days | 90 days |
| Extensions supplied by | `-addext` flags | `-extfile data/tls.ext` |

`TUNNEL_DOMAIN` is the environment variable holding the tunnel's domain from the Claude Console.

The CA comes from a single `openssl req -x509 -newkey rsa:2048 -nodes` command carrying three extensions: `basicConstraints=critical,CA:TRUE`, `keyUsage=critical,keyCertSign,cRLSign` and `subjectKeyIdentifier=hash`.

The server certificate has a different trio: `subjectAltName = DNS:${TUNNEL_DOMAIN},DNS:*.${TUNNEL_DOMAIN}`, `authorityKeyIdentifier = keyid,issuer` and `extendedKeyUsage = serverAuth`. On macOS or Linux it is requested and signed like this:

```bash
openssl req -newkey rsa:2048 -nodes \
  -keyout data/tls.key -out /tmp/server.csr \
  -subj "/CN=${TUNNEL_DOMAIN}"
openssl x509 -req -in /tmp/server.csr \
  -CA data/ca.crt -CAkey data/ca.key -CAcreateserial \
  -out data/tls.crt -days 90 -extfile data/tls.ext

chmod 644 data/tls.key
```

The file to give the Console is `data/ca.crt`. Uploading or pasting it through **Add certificate** on the tunnel detail page clears the **Needs certificate** badge.